No methods listed in a Claude Tag rule event can mean either of two things. The domain entry may match every method, which the Activity Feed records as an empty value. Or the organization uses a customer-managed encryption key, or couldn't be checked for one, and then the value is empty no matter what changed. Rule out the second case before reading an empty `methods` field on `ccr_agent_proxy_rule_created` or `ccr_agent_proxy_rule_updated` as "all methods." The Claude Tag API remains a beta and requires a Claude Enterprise organization.